Imagine two agents whose definitions both declare the same Slack MCP server, running in separate threads of one Claude Managed Agents session (beta). Both authenticate with the single matching token stored in the user's vault, since each one declares that server itself. The token does not have to be attached thread by thread. This is the vault rule for multiagent sessions: credentials from the session's `vault_ids` apply to all threads.